**Connecting a service that wants an app registered first**

A game studio's tools programmer, Ravi, keeps pasting bug reports into Claude Code because his tracker refused the automatic login setup when he added it. The tracker is an MCP (Model Context Protocol) server that needs pre-configured OAuth credentials, which take three steps.

First, Ravi creates an app in the server's developer portal and notes the client ID and client secret. If the form asks for a redirect URI, he picks any available port and enters `http://localhost:PORT/callback` with that port, for example 8080.

Second, he adds the server with those credentials, setting the callback port to the port in that URI. Because he added the server earlier, he removes it first:

```bash
claude mcp remove my-server
claude mcp add --transport http \
  --client-id your-client-id --client-secret --callback-port 8080 \
  my-server https://mcp.example.com/mcp
```

Third, he runs `/mcp` in Claude Code and follows the browser login flow.